**Q: What happens to fixes the claude-quickstarts review crew already offered once I push more commits?**

An earlier fix from the pull request review crew stays in the offer, at no model cost, if it still applies, still passes, and its earlier review did not fail it or object to it. The comment says it was carried from an earlier push, that its tests ran again, and that it was not reviewed again. When the run has new fixes to review, though, the carried ones are reviewed with them. A fix that no longer applies or no longer passes goes back to the patcher, the agent that writes fixes. Fixes to one file are checked in the order they were made, each on top of the one before.